**Which Claude Code effort level fits small or routine tasks**

Renaming something, brainstorming, or producing a first sketch while you check every answer yourself calls for `low` effort in Claude Code. Building a clearly scoped new feature is everyday engineering, and on Opus and Sonnet models whose default is `medium` (Opus 5.5 and later, Sonnet 5.5 and later), that default is the level to use. When the model starts higher, as Opus 4.7 does at `xhigh`, dropping to `medium` is the option for work where cost matters enough to trade away some intelligence.